The policy team sends a platform engineer a single new sentence, and she would rather not recompile the whole policy document or hand-edit JSON for it. The content moderation pipeline in the Claude Cookbook guide "Content policy enforcement with Claude" has a Python function for this case, `pipeline.compile_single_rule`:

```python
addition = compile_single_rule(sentence, active, schema, context_schema)
```

`sentence` is the plain-English policy text and `active` is the current ruleset. Claude compiles the sentence against the schema and reuses existing derived fields (model-judged fields) where they fit. The result passes through the same repair loop as a full compile, in which validator problems go back to Claude to fix. The additions are then appended as a new version of the ruleset, for example with `active["rules"] + addition["rules"]`. Rulesets are versioned artifacts and are never edited in place.